The component methods of the Zoom Video SDK UI Toolkit display individual parts of its interface. `showControlsComponent()` displays the control bar, `showChatComponent()` the chat panel, `showUsersComponent()` the participants list and `showSettingsComponent()` the settings panel, while `hideAllComponents()` hides all components. The ui-toolkit skill of the partner-built Zoom plugin for Claude shows them called like this:

```javascript
uitoolkit.showControlsComponent(container);
uitoolkit.showChatComponent(container);
uitoolkit.showUsersComponent(container);
uitoolkit.showSettingsComponent(container);
uitoolkit.hideAllComponents();
```